**Covering another host when a Claude Tag Bundle is full of domain entries**

A Bundle can hold only so many domain entries. When it is full and you need to allow or block one more host, look for an entry whose action, ports, methods, and paths suit you, and add the host there. Alternatively, remove an entry to make room. The Claude Tag API (beta, for Claude Enterprise organizations only) announces this condition with HTTP `400` and the message "the bundle holds as many Bundle Domains as it can", under the code `domain_limit_exceeded`.